Dana manages Workspaces for a software consultancy and wants one bucket to serve only the Workspaces that share a particular user profile. Her current safeguard is a note in the team wiki asking colleagues not to attach it elsewhere.

The Claude API's External Storage beta can enforce this. Create External Storage (`POST /v1/organizations/external_storage`, header `anthropic-beta: efs-2026-10-01`) registers a bucket in the organization's own cloud account, and its optional `user_profile_id` binds the storage to a user profile.

```json
{
  "provider_config": {
    "type": "aws",
    "account_id": "111122223333",
    "bucket_name": "northpier-claude-data",
    "region": "us-east-1"
  },
  "user_profile_id": "uprof_01SDCCSbTxrXDpWc1phhtcfK"
}
```

Once bound, the storage can be attached only to Workspaces with that profile. Two conditions apply. The binding can't be changed later, so Dana should confirm the ID before sending the request, and the bucket's setup must name the same ID.